**Q: I've built registry searches before, and endpoint wording varies a lot between records. How does the Clinical Trial Forecast skill describe the disease and the endpoint in its configuration?**

A: Both go in the `indication` field of `project.json`, which Claude writes under the `forecast_scope.md` prompt of the Clinical Trial Forecast skill (Anthropic's anthropics/life-sciences repository). The field holds `name`, `aliases`, `reference_population` (the population the trial enrolls, in a line) and `key_endpoint`. The `key_endpoint` has four parts:

- `label`
- `description`: the efficacy measure that the trial and its precedents are judged on
- `keywords`: 5-10 words or phrases that find the endpoint in registry outcome text
- `typical_timepoint_weeks`: a number, or null